**Q: What happens to a shell command in Claude Desktop on 3P when the provider's Manual-mode review returns no verdict? Blocked or run?**

Your `builtinToolPolicy` setting decides. This applies to Manual-mode sessions in the Claude tab in Claude Desktop 19.39161.1 or later, where the inference provider is asked to review Claude's shell commands.

By default, a command with no verdict runs. Claude can still refuse it if the content of the request prevented the review, for example because the request was too long. If you'd rather have a person decide, set `Bash` to `"ask"` in `builtinToolPolicy`, and Claude asks the user before running the command.